# Code review: a Ruby helper for Claude's `thinking` field

A pull request adds a Ruby helper that builds the `thinking` hash for streamed Claude Messages API requests to Claude Sonnet 5 (`claude-sonnet-5`).

```ruby
def thinking_config(fast)
  { type: fast ? "disabled" : "adaptive", display_: "omitted" }
end
```

**Comment 1: wrong key.** The `display_` spelling, with its trailing underscore, is for the typed Ruby class. This helper returns a plain hash, which takes `display:`.

**Comment 2: the fast branch breaks once the key is corrected.** The API returns a 400 error when `display` accompanies `"disabled"`, and likewise with `"between_tools"`. Give the branch its own hash:

```ruby
def thinking_config(fast)
  if fast
    { type: "disabled" }
  else
    { type: "adaptive", display: "omitted" }
  end
end
```

**Comment 3: the description says `"omitted"` saves money.** It doesn't. The `display` field only selects the text held in thinking blocks, and it leaves billing, generation and the signature alone. What `"omitted"` does give this streaming code is an earlier answer, since no thinking text is sent. Reasoning blocks and progress update blocks are both empty, and no beta header is needed. If the team later wants `"summarized"`, `"updates"` or `"titles"`, the value can change between requests.

**Comment 4: callers must not assume a thinking block.** If Claude Sonnet 5 skips thinking on a request, the response has no such block, regardless of `display`.

**Comment 5: a note on the default.** Claude Sonnet 5 thinks by default. On a model like that, a bare `{ type: "adaptive" }` matches a request with no `thinking` field, in behavior and in caching.